**Code style of the Customer Support Agent quickstart**

The Customer Support Agent in the anthropics/claude-quickstarts repository follows four style rules from CLAUDE.md. Its TypeScript runs in strict mode with proper interfaces. Components are function components that use React hooks. Formatting follows the ESLint Next.js configuration. UI components come from the shadcn/ui components library.